While setting up the Claude for Manufacturing plugin, a plant manager hands over forty files at once, among them a spreadsheet with a cryptic name that nobody remembers creating. She wonders whether every page will be read and what becomes of the mystery file. The plugin's `onboarding` skill has a rule for its bulk document intake step: "Classify first, deep-read second." On the first pass, Claude is told to read only a header row or a first page of each file. A file is read in full only if it routes to one of the setup steps. When a file cannot be identified, the skill has Claude put it by name on the gaps list, the record of what setup still lacks, and ask about it in one line.